A newsroom research assistant on `claude-opus-5-6` has middleware that watches for tools Claude finds and pastes their full definitions into the system prompt. The developer wrote it on the assumption that Claude would otherwise see only a name.

The middleware is unnecessary with the Claude API's tool search tool. Tools marked `defer_loading: true` are excluded from the system-prompt prefix. When a search discovers one, the API appends a `tool_reference` block, a pointer by name, inline in the conversation:

```json
{ "type": "tool_reference", "tool_name": "get_weather" }
```

Before Claude reads the conversation, the API expands that pointer into the complete definition. Developers never perform the expansion. One condition applies: every matching definition, here `get_weather`, must be supplied in the request's `tools` parameter. Tool search runs on Claude 4.5 and later models, in both its regex and BM25 variants.